**Checking for failed work after a run finishes**

Failed work in a workflow run shows up in the events of the run's individual threads, so read each thread's events to find it. In the Claude Managed Agents beta, the workflow is a program written by the agent, and it can handle a failed agent and carry on. A thread's work may fail, or a thread may never be created, and the program can still reach its end. The run's `result` is then `{"type": "completed"}`, which reports only that the workflow finished running.